**How the Agent SDK runtimes of commerce-agents choose a platform**

Anthropic's `commerce-agents` repository defines a shopping agent and a merchant agent that can run on the Messages API, the Claude Agent SDK, or Managed Agents. On the Agent SDK path there is no HTTP client object to configure. The `claude-agent-sdk` package launches the Claude Code CLI, and the CLI decides from its environment variables whether to call AWS Bedrock, GCP Vertex AI, Microsoft Foundry, or an in-house gateway.

The entry point is `make_options()`, which returns a pair, `(options, toolset)`. It is imported from `shopping_agent_sdk` for the shopping role and from `merchant_agent_sdk` for the merchant role. Platform variables go into `options.env`, and they have to be there before `ClaudeSDKClient` is opened. Because the SDK lays `env` over the environment that the process inherited, the dictionary only needs the platform variables.

The repository's deployment guide, `docs/deployment.md`, shows the pattern with Bedrock:

```python
from claude_agent_sdk import ClaudeSDKClient
from shopping_agent_sdk import make_options

options, toolset = make_options()
options.env.update({"CLAUDE_CODE_USE_BEDROCK": "1", "AWS_REGION": "us-east-1"})
options.model = "us.anthropic.claude-sonnet-5-5"
async with ClaudeSDKClient(options=options) as client:
    ...
```

Here `CLAUDE_CODE_USE_BEDROCK=1` selects Bedrock's Invoke API, and it is the one variable that the guide lists as required for that target. No key appears in the code, since credentials come from the AWS standard chain. Model ids on the Invoke API are inference-profile ids. A deployment can also set `ANTHROPIC_BEDROCK_BASE_URL`, which is optional.